Birdwatchers submit snapshots to a field-journal app and want a description of what the camera caught. The developer, working in Python, needs a way to put each picture in front of Claude.

The Files API does it in two steps. Upload the picture with its filename, open file and content type, then send a Messages API request whose user message pairs a text question with an `"image"` block pointing at the upload's ID:

```python
image_file = client.files.upload(
    file=("photo.png", open("photo.png", "rb"), "image/png"),
)

response = client.messages.create(
    model="claude-opus-5-6",
    max_tokens=16000,
    messages=[{
        "role": "user",
        "content": [
            {"type": "text", "text": "Describe the bird in this photo."},
            {"type": "image", "source": {"type": "file", "file_id": image_file.id}}
        ]
    }],
)
```

The upload is free, and the image is billed as input tokens when a message uses it. This needs SDK 0.124.0 or later, with no beta header, and does not run on Amazon Bedrock or Google Vertex AI.